**Q: I'm on Windows and my friend is on a Mac. We both want to start the Go MCP weather server from an empty folder. Are the setup commands different?**

A: Only two of them differ. For the Go weather server from the Model Context Protocol (MCP) tutorial, your friend on macOS (or anyone on Linux) runs:

```bash
mkdir weather
cd weather
go mod init weather
go get github.com/modelcontextprotocol/go-sdk/mcp
touch main.go
```

In Windows PowerShell, you use `md weather` in place of `mkdir weather` and `new-item main.go` in place of `touch main.go`:

```powershell
md weather
cd weather
go mod init weather
go get github.com/modelcontextprotocol/go-sdk/mcp
new-item main.go
```

Either way you get a Go module named `weather`, the MCP Go SDK as a dependency, and a `main.go` file for the server code. Both machines need Go 1.25 or higher.